**Q: I'm new to all this. How do I actually switch over to Claude Fable 5.2?**

Anthropic lists three ways to use Claude Fable 5.2. The first is to pick it in the model selector. The second applies to Claude Code, where version 2.1.321 or later accepts this command:

```
/model fable
```

The third is to call the model by its ID, for example by setting the model in a Messages API call to:

```
claude-fable-5-2
```

The version condition matters for the second route: Anthropic specifies Claude Code 2.1.321 or later for selecting Claude Fable 5.2 with `/model fable`.